**Managed settings in Claude Code**

Managed settings are a tier of Claude Code configuration that administrators deploy for organizations needing centralized control. They rank above both user settings and project settings. The ranking isn't absolute, because a developer can still change or add to some values. Server-managed settings carry a further limit: they are a client-side control, and there are cases where a Claude Code session doesn't apply them.